The limitation zone is where an AI model's knowledge runs thin. According to Claude Academy's AI Capabilities and Limitations course, it holds five kinds of topics: rare, post-cutoff, niche, local, and contested. Post-cutoff means later than the knowledge cutoff, the date when the model's knowledge was frozen. Jargon specific to one industry, regulations that apply in one region, and something that changed in the last year are typical examples.